**Knowing when a cut-off answer can be finished**

Match recaps at a sports-news site are drafted by Claude with server tools. Occasionally a draft is refused partway through, and the site's retry makes a second model begin from a blank page and repeat the tool work.

Fallback credit, a Messages API beta (`fallback-credit-2026-07-01` on both requests), can save the partial draft. Look at `fallback_has_prefill_claim` in the refusal's `stop_details`. A value of `true` means that the retry may continue the response. Add the refused `content` to the end of `messages` as one assistant message, after dropping tool calls that have no result and trimming trailing whitespace. Send it with the token to a permitted fallback model within 5 minutes.

The fallback model resumes at that point, and server tools that already ran are not rerun. If server tools ran and the flag is `true`, the token works only for such a continuation.